# Troubleshooting: Claude Code sessions don't auto-connect to Remote Control

**Symptom.** Your organization's default is to auto-connect, yet new interactive Claude Code sessions don't join Remote Control, so they never appear at claude.ai/code or in the Claude app. Your environment has `DISABLE_TELEMETRY` or `DO_NOT_TRACK` set.

**Cause.** When only `DISABLE_TELEMETRY` or `DO_NOT_TRACK` is set, sessions don't auto-connect through the organization's admin default or through Claude Code's own default.

**Rule out other blockers.** If something else makes Remote Control unavailable, such as `CLAUDE_CODE_DISABLE_FEATURE_FLAGS` or an LLM gateway, work through Remote Control's general requirements instead. Those include a Pro, Max, Ultra, Team, or Enterprise plan (API keys are not supported) and, on Team and Enterprise, an Owner enabling the feature.

**Fix.**

1. Confirm that your Claude Code version meets the requirement for these two variables.
2. Find out whether your organization requires Trusted Devices.
3. If it doesn't, run `/config` and turn on **Enable Remote Control for all sessions**.
4. If it does, Remote Control can't be used while either variable is set. Unset whichever one you set. Should sessions still fail to auto-connect, turn on **Enable Remote Control for all sessions** in `/config`.

**Check the value.** The `/config` option has three settings. `on` connects whenever an interactive session starts, `off` disables auto-connect in your user settings, and `default` defers to the admin default or Claude Code's own. With one of these variables still set, pick `on`, because the defaults won't connect you.

**Other surfaces.** In the VS Code extension, look for **Enable Remote Control for all sessions** in the command menu's Settings section. The Desktop app also has an auto-connect setting.